**`--max-turns` and `timeout` in Claude Code GitLab jobs**

`--max-turns` and `timeout` both bound a Claude Code run in GitLab CI/CD (beta), but they measure different things and belong to different tools. `--max-turns` is a Claude Code CLI flag that limits the number of back-and-forth iterations. `timeout` is GitLab's job-level keyword, and it limits total job execution time:

```yaml
claude:
  stage: ai
  timeout: 30m
```

Setting appropriate values for both is a way to optimize costs, since runs consume runner compute minutes and API tokens.